None of the host files shared with containers in the MCP tunnels quickstart stack is mounted writable. In this Docker Compose setup for Claude Platform's MCP tunnels (research preview), `mcp-proxy` sees `./config/mcp-proxy.yaml` as `/etc/mcp-gateway/config.yaml` and the `./data` directory, which holds the TLS certificate and key, as `/data`. The sample server container `hello-mcp` sees `./hello_server.py` as `/app/hello_server.py`. All three mounts in `docker-compose.yaml` carry the read-only suffix `:ro`.